**Q: Our host app supplies `managedSettings` to the Claude Agent SDK for TypeScript. Can we restrict marketplaces from there, and will our lists override what the admin configured?**

You can restrict them, but you can't override the admin. Version 0.3.282 added support for `strictKnownMarketplaces` (the allowlist) and `blockedMarketplaces` (the blocklist) in host-supplied `managedSettings`. The two combine with admin policy differently. Your allowlist applies only where admin policy sets none, so it has no effect where the admin already has one. Your blocklist adds to the admin's, so a marketplace on either list is blocked.